**The Subscription tag in the Zoom Commerce API reference**

Subscription is one of eight tags, or endpoint groups, in `commerce.md`, the Zoom Commerce API reference in the rest-api skill of the partner-built Zoom plugin in the GitHub repository anthropics/knowledge-work-plugins. The tag holds five operations, and each of them uses the HTTP GET method. Their operation IDs are `getAllSubscriptions`, `getSubscriptionDetails`, `getSubscriptionVersions`, `getAllTrialSubscriptions` and `getTrialDetails`. The first three have paths under `/commerce/subscriptions`, and the last two have paths under `/commerce/trials`.